Before planning a deployment of self-hosted Claude Managed Agents, check whether your organization has access to it. If you're a member of a Claude Console organization that has already been granted access, sign in at platform.claude.com and switch over to it. If not, access has to be requested, and the people who take that request are your Anthropic account team.